**Q: I'm new to this and mostly care about our tax filings. What does the Anrok plugin give Claude for those?**

Filings get four tools in the Anrok plugin for Claude. Going by their names, list_filings lists the filings and get_filing_summary retrieves a filing summary. The remaining two are list_filing_remittances, for remittances, and list_filing_transaction_ids, for transaction IDs tied to filings. All four begin with list or get, which fits the plugin's description in the Claude marketplace: filings appear there among the kinds of Anrok data that Claude can read once the plugin is connected.